The Kindora Funder Discovery listing on the Claude marketplace makes a claim about speed and a claim about evidence. It says the plugin helps nonprofit leaders "discover aligned funders faster," and that it does so "with real data on who funds causes like yours." Aligned funders, in this usage, are funders who support causes similar to the nonprofit's own.